A legal operations manager is asked for a report that sets unsigned agreements beside the sales team's customer accounts. The agreements live in the legal department's system and the accounts live in a different one, so he usually exports both and matches rows by hand.

LawVu's listing in the Claude marketplace describes another route. LawVu is a platform for in-house legal teams that holds matters and contracts, and the listing says its data can be combined with information from other connected systems for cross-system reporting and analysis. It names CRM (customer relationship management) and HR (human resources) platforms as examples. The condition is in the word "connected": the other system has to be connected too. With both LawVu and the CRM linked to Claude, the manager can draw on the two sets of data for a single report.